When a marketer asks "can we say this" about a tagline, or wonders "is this puffery or a problem", the underlying need is to learn which statements require evidence, which should be reworded and which should be removed. Anthropic's claude-for-legal repository on GitHub assigns that job to the `marketing-claims-review` skill in its Product Counsel plugin, product-legal. Requests like "check these claims" and "review this marketing copy" are also meant to trigger it, as is pasting an ad, an email or landing page text.